**My agent's `allowed_domains` includes a site, but our Claude Console admin has restricted domains for the whole organization. Which one wins?**

Both apply, so neither overrides the other. On the Capabilities page of the Claude Console, an administrator can turn off web search or web fetch, or restrict the domains they may use, and those settings carry into Claude Managed Agents (beta) sessions. With domain restrictions in place, a search result or a fetched URL has to pass the organization's restrictions and also the tool's own domain lists. Listing the site on your agent doesn't get around the admin's rule. If the admin turns a tool off entirely, each call to it returns an error result to the agent, and the session carries on.